**How long before the ticket can be closed?**

The incident bot at a hotel-booking company closes a ticket once a compromised employee's connected apps have lost access. Its author doesn't know which apps the employee connected or how long to wait.

No list of apps is needed. The Admin API sign-out request for Claude Enterprise, `POST /v1/organizations/users/{user_id}/sign_out`, ends the OAuth tokens issued for the organization no matter which app holds them, whether that is Claude Code or a third-party app. Each of those apps has to sign in again.

A token almost always stops working at once, and an hour is the upper bound, so the bot can hold the ticket open for one hour after the 200. The endpoint is in beta: it needs the `write:members` scope and the header `anthropic-beta: admin-user-sign-out-2026-10-08`. Tokens issued for other organizations, or to the person's account itself, aren't ended by this call.